**Choosing where remote worktrees go in Claude Desktop**

You can have Claude Desktop put the worktrees of an SSH connection in a remote folder like `~/worktrees`, with two exceptions. If the remote machine runs Windows, or your organization limits the folders that sessions may use, worktrees stay in the project folder. Otherwise, find the connection in the environment selector, listed under **Other machines** or **SSH**, hover over it, and click its gear icon, followed by **Edit connection…** when that is shown. Type the path into **Worktree folder** and confirm with **Save changes**.